**`while response.stop_reason == "tool_use"`: the agentic loop with error handling (Python)**

This condition drives a hand-written Claude API agentic loop, which continues as long as Claude asks for tools. Each pass builds one `tool_result`, successful or failed, per `tool_use` block in `response.content`. It appends Claude's content as an assistant message and all results as one user message, then calls `client.messages.create` again with the same `tools`. `run_tool` is the application's dispatcher, and `response` starts as the first API reply.

```python
while response.stop_reason == "tool_use":
    tool_results = []
    for block in response.content:
        if block.type == "tool_use":
            try:
                result = run_tool(block.name, block.input)
                tool_results.append(
                    {"type": "tool_result", "tool_use_id": block.id, "content": json.dumps(result)}
                )
            except Exception as exc:
                tool_results.append(
                    {"type": "tool_result", "tool_use_id": block.id, "content": str(exc), "is_error": True}
                )

    messages.append({"role": "assistant", "content": response.content})
    messages.append({"role": "user", "content": tool_results})

    response = client.messages.create(
        model="claude-opus-5-6",
        max_tokens=1024,
        tools=tools,
        messages=messages,
    )
```